**Blank outputs are passing my grader**

*Asked:* As a test, I sent empty strings through my Claude API eval and many of them passed. What does that tell me? And what would the opposite result mean?

*Answered:* Empty output is a null baseline, a deliberately bad input (a constant answer or the majority class also works) that ought to fail. When it doesn't fail, the grader is too lenient.

The mirror test is the oracle: the reference answers, or a variant that should score near 100%. An oracle that doesn't pass means that either the harness or the grader is broken, so inspect both. Fix whichever problem turns up before the first full pass.